A ticketing company's seat-map assistant runs on Claude Models on Google Cloud (Anthropic managed), in a workspace on Legacy ZDR (ZDR means Zero Data Retention). The developer wants to move it to the arrangement with company-owned storage, and also hopes that last month's traffic will come along.

That arrangement is Enterprise Frontier Safeguards (EFS), which is in beta. With Legacy ZDR on Claude Models on Google Cloud (Anthropic managed) or on Claude Platform on AWS, the route is a new workspace: create it and select **Enterprise Frontier Safeguards** during creation. The assistant then sends its requests from that workspace.

Last month's traffic stays outside EFS. Coverage begins when the configuration takes effect, and requests from before that point aren't covered. Data written earlier remains where it was written until it expires.